**Allow local MCP servers in Claude Desktop 20.24353.0 or later**

The **Allow local MCP servers** switch, on the **Connectors** page under **Desktop 3P**, has no effect on Claude in Chrome in Claude Desktop 20.24353.0 or later. Earlier versions of Claude Desktop on third-party (3P) don't connect to the browser extension while the switch is off, so an admin may be relying on it to keep the extension off. Such an admin must turn off **Enable for your team** before the devices update.